Seeing `session.status_idle` with `stop_reason.type: requires_action` right after a tool call is what a Claude Managed Agents client should expect from a tool set to ask every time. The session resumes once a `user.tool_confirmation` event arrives. That behavior belongs to the `always_ask` permission policy; with async tools only the affected call waits and the idle event might not come. A tool that simply executes, with no approval step, is on the opposite fixed policy, `always_allow`.